Moving to the new unified Claude experience, which Enterprise admins turn on as Chat and Cowork unified, also moves memory to a new memory system. The old memory may be deleted 14 days after the move. It may be deleted sooner than that if it is past the organization's data retention period.